`placement` is an enum attribute of `organizationAnnouncement`, the Claude Desktop on 3P managed-configuration key (since 5.1231.0) that shows everyone a closable message from the organization. It accepts two values. `inline`, the default, renders the message as a card on the start screens of Claude and Code. `modal` renders it as a dialog over the whole window.

```json
{
  "organizationAnnouncement": {
    "title": "New model available",
    "body": "A new model is now available to everyone.",
    "placement": "modal"
  }
}
```